**A final result can overwrite a running one**

With Claude async tools, a slow call is first answered with a running result (`"status": "running"`) and later with a final one. Say the history ends with the message that holds the running result for a `run_tests` call, and nothing from Claude is stored after it. The final result then takes the running result's place in that same `user` message, and results for other calls join it there. Had a response from Claude been stored in between, the final result would start a new `user` message. In Anthropic's Python loop for the Messages API, the function applying this rule is `add_results`.